**Allowing $20 for a session that runs on its own**

To allow $20 for an unattended session on self-hosted Claude Managed Agents, enter "2000", because the amount is counted in cents, and "20" would mean 20 cents. Such a cap became necessary with version 0.20.0, in which a turn that calls sandbox or custom tools stopped halting at 500 model replies and could run without a limit. The control that every unattended session should have is a session budget.